The Claude 4 Invite Sweepstakes chose its winners by chance. Under the Official Rules, Anthropic was to conduct a random drawing from among all eligible entries received, selecting 5 winners every day for 10 days. The drawings were set to start on or about May 27, 2025, while the entry period for this Claude.ai referral promotion was still open.